**Q: I updated Claude Code and can't find ultraplan anywhere. I'm fairly sure it's still there and I'm just missing a setting. Where did it move?**

It didn't move: Claude Code 2.1.222 removed the ultraplan feature. The changelog entry for that version reads "Removed ultraplan feature". Two similarly named things appear in neighboring releases and are easy to confuse with it. Version 2.1.221 improved the error messages of `/ultrareview`, and version 2.1.223 pointed to `/code-review ultra` for a deep cloud review. Both of those concern code review, while the removal in 2.1.222 names ultraplan.